Every internal Anthropic tool able to reach a customer's covered prompts and responses is instrumented to emit an event whenever someone views that content. The person viewing must be acting under a published reason code, and the purpose must be either incident response or safety review. These are design principles of Access Transparency, the Claude Platform capability that makes human access by Anthropic personnel visible to eligible organizations through the Compliance API.